**Q: In Claude Code's Bash permission rules, a wildcard can only go at the end of the command, can't it?**

No, it can go anywhere in the rule. Claude Code 2.1.0 added wildcard pattern matching for Bash tool permissions using `*` at any position. The changelog gives three example rules:

```
Bash(npm *)
Bash(* install)
Bash(git * main)
```

In `Bash(npm *)` the wildcard sits at the end, after `npm`. In `Bash(* install)` it comes first, before `install`. In `Bash(git * main)` it falls in the middle, between `git` and `main`. All three placements are valid from version 2.1.0.